Before accepting a Kubernetes pod's token through Claude Workload Identity Federation (WIF), Anthropic needs the issuer's keys to check the signature. A cluster that exposes its key endpoint publicly, over HTTPS on port 443, meets this requirement. A cluster that doesn't can still qualify if someone retrieves the keys from inside it and registers them directly with Anthropic. The key set is the JWKS, and registering it directly is called `inline` mode.